# How to add another service to Claude after connecting Gmail

The Gmail connector in claude.ai gives Claude access to email in the Google account you signed in with. When a task involves a different service, you add a connector for that service. A connector is a link between Claude and an outside product, and the place to find one is the Connectors directory.

1. **Name the service that holds the data.** Suppose you asked Claude to summarize an email thread about next week's review, and now you want it to look at your calendar too. The service you need is Google Calendar.
2. **Open the directory.** In claude.ai, go to `https://claude.ai/customize/connectors`. This is the same directory where Gmail is listed.
3. **Browse for a match.** The directory carries two kinds of entries, verified integrations and community integrations, and you can look through both.
4. **Connect it.** Once you have found the connector for your service, connect it from the directory. In this example, the Google Calendar connector lets Claude access your calendar information.
5. **Read that connector's own guidance.** Google Calendar has a documentation page of its own, separate from the Gmail page, so consult it for calendar questions.

For comparison, connecting Gmail meant opening its directory page, selecting **Connect**, **Connect to Claude**, or **Add**, and signing in to Google. Afterward it appeared in your list at `https://claude.ai/customize/connectors/yours`. "Get started with connectors" holds the full walkthrough, including troubleshooting, and "Add a connector from the directory" covers finding and connecting a connector for another service.